Tool-failure logging in the Claude SDK tool runner (beta), the helper that runs tools when Claude calls them, differs by language. The Python SDK writes the full exception, stack trace included, through the standard `logging` module whenever a tool raises an unhandled exception. The TypeScript, Java, C#, Go, PHP and Ruby SDKs record nothing about a failed tool. In those languages, the tool function has to catch the exception and log it before returning or rethrowing.